**Questions about the output contract of `k12-lesson-plan-creation`**

*What is the output contract, and when is it read?*
It is the file `references/output.md` in the `k12-lesson-plan-creation` skill, published in Anthropic's GitHub repository anthropics/k12-teacher-skills. The skill loads it at Step 5 on every path, before any document is made.

*Does it control the layout of the documents?*
No. Its rules are hard requirements for content. How documents look depends on the path's rendering file, either `rendering/claude-artifact.md` or `rendering/docx.md`.

*How long can the writing run?*
A paragraph holds at most 3 sentences, and a bullet is a one-idea fragment of about 15 words or fewer without semicolon-chained clauses. Once a section exceeds about half a page of continuous prose, it has to be restructured. Headings are in sentence case, and no instruction appears in more than one place.

*Can the materials list include items that no phase uses?*
It cannot, because the list and the lesson phases must agree exactly. A named phase uses every listed item, and each counted set matches its enumeration. The rule also runs from the student page back to the plan: a handout, cards, a manipulative, a source or a tool that students use is named in Materials and in the phase that uses it.

*How is the type of student task chosen?*
The skill named by the standard decides it. Decoding, spelling and writing are done on paper with real words on a student page, while listening and speaking call for spoken, pointed, sorted, drawn or circled responses. Every task after the lesson's scope statement is bound by that statement.